Dropping one skill out of three from a Claude Managed Agents (beta) agent is done by updating the agent with an array of the two that remain, because the new array takes over from the stored one completely. Removing all of them takes an empty array or a null value (`null`, or `None` in the Python SDK). This full-replacement behavior applies to the agent's three array fields: `skills`, `tools`, and `mcp_servers`. Emptying the skills from Python looks like this:

```python
client.beta.agents.update(agent.id, skills=[])
```